**Pinging every few minutes overnight feels silly. Any other way to keep the prompt cached?**

*Our internal support tool built on the Claude API gets a handful of questions at night, far apart, and people notice the slow first reply. Right now a job sends a `max_tokens: 0` request just under every 5 minutes.*

Switch the cached prefix to the 1-hour TTL by using `ttl: "1h"`. The TTL is how long a prompt cache entry lives, and your short interval exists only because the default cache needs a re-warm at least every 5 minutes during idle periods. With the 1-hour TTL, the same `max_tokens: 0` re-warm requests can go out less often. The entry still expires, so keep a schedule that fires before the TTL runs out whenever gaps in real traffic are longer than that.